# Worked example: moving to a new laptop with an export from Claude Desktop on 3P

Priya uses Claude Desktop on third-party (3P) and is getting a replacement laptop. A user's data can reach a new device in two ways, with an export or with a copy. Her administrator chooses the export.

**1. The administrator turns on the feature.** Two keys under `claudeAiImport` control export and import. The administrator first turns on only `exportEnabled`, which has no effect, because `exportEnabled` works only when `enabled` is on. With both `enabled` and `exportEnabled` on, Priya can export.

**2. Priya exports her data to a zip file.** The file isn't encrypted. Her sessions, project files, designs, slide decks, memory, scheduled tasks, skills, plugins and the arguments of her local MCP servers are copied as they are. If a password or API key is written in any of them, it is in the file too, so she keeps the file private.

**3. She imports the file on the new laptop.** Users should import only their own exports, so she uses the file that she made herself.

**4. She notes what didn't travel.** These items stay on the old device:

- sign-ins
- connector tokens
- saved provider API keys
- the values of environment variables for the local MCP servers that she added

One of her local MCP servers takes an API key through an environment variable. That value isn't in the export, although the server's arguments are.

**5. She cleans up.** Once she no longer needs the export, Priya deletes every copy of the zip file.